The owner of a sourdough bakery swears the production agent's note on proofing times was right three days ago. The developer has pulled up the list of past changes and can see IDs and operations, but not what the note said.

With Claude Managed Agents memory stores (beta), each change to a memory is saved as a memory version. Retrieving one version returns the same fields as the list response plus the full `content` body (`Content` in C# and Go). Reading old text therefore takes two steps: pick a version ID from the list, then fetch it. In Python:

```python
versions = client.beta.memory_stores.memory_versions.list(
    store.id,
    memory_id=mem.id,
)
version_id = versions.data[1].id

version = client.beta.memory_stores.memory_versions.retrieve(
    version_id,
    memory_store_id=store.id,
)
print(version.content)
```

No dedicated restore endpoint exists. To roll back, the developer writes that content back with `client.beta.memory_stores.memories.update()`. Past versions might be deleted after 30 days.